**No arguments in, one string out**

Three steps turn an Okta service app's credentials into an identity token for the Claude API in Python: post to `/v1/token` under the issuer URL, check the HTTP status, and read `access_token` from the JSON body.

```python
response = httpx2.post(
    f"{os.environ['OKTA_ISSUER']}/v1/token",
    data={
        "grant_type": "client_credentials",
        "scope": "anthropic.access",
        "client_assertion_type": "urn:ietf:params:oauth:client-assertion-type:jwt-bearer",
        "client_assertion": build_signed_client_assertion(),
    },
)
response.raise_for_status()
return response.json()["access_token"]
```

Here `build_signed_client_assertion()` stands for workload code that signs a JWT with the Okta app's private key. Wrapped in a parameterless function returning `str`, such as `def fetch_okta_token() -> str:`, these lines form the token provider for Workload Identity Federation.